**Why an access token is not in the MCP Inspector's `oauth.json`**

Opening `~/.mcp-inspector/storage/oauth.json` to find an access token or refresh token will not work, because the MCP Inspector keeps secrets out of that file. The same applies to DPoP keys, IdP session tokens, registration access tokens, client secrets and client private keys. All of them are sent to the Inspector's secret store instead. When the operating system's keychain can be reached, that keychain serves as the secret store.